A game studio forms a new team for every title, renames it when the title is announced, and dissolves it after launch. A producer mirrors these changes by hand in the studio's Claude Enterprise organization, and a tools programmer wants the project tracker to do it.

The Admin API can manage Claude Enterprise groups throughout that cycle. With an Enterprise Admin API key that has the `write:rbac_groups` scope, the tracker can create a group, rename it, delete it, and add or remove its members. That scope covers the group `POST` and `DELETE` endpoints, while group `GET` endpoints need `read:rbac_groups`.

These endpoints are not available to Claude Console organizations. They also cannot change groups provisioned by an identity provider (`source_type: "scim"`), because the provider owns the name and membership of those groups.